**Finding out which MCP features are being retired**

Kwame administers internal tooling for a regional hospital supplier and keeps a hand-made spreadsheet of protocol capabilities that he has heard are being phased out, pieced together from chat threads. He cannot tell whether it is complete, or what should replace each item.

The Model Context Protocol (MCP) publishes this list itself. Its deprecated features registry lists the features currently marked Deprecated, the label for a feature that is still part of the specification but scheduled for removal. Every Deprecated feature also documents a migration path, or states that no migration is required.

Kwame can replace the spreadsheet with two steps. First, he compares the features his servers use with the registry. Second, for each match he reads the documented migration path and either schedules that work or records that none is needed.